A financial advisor has a review on Thursday with a couple who hold several private funds. She knows what those funds are worth, but she can't yet say whether they are a small slice of the family's money or a large one.

The `alts-brief` skill in Anthropic's Claude for Financial Advisors plugin covers this in Step 2. It has Claude pull the household's liquid book from the portfolio platform, which is Orion Connect, Addepar or Envestnet. The step gathers total liquid or investable assets, the current cash balance, the IPS (investment policy statement) or model target allocation to alternatives as a percentage, and household AUM (assets under management). These figures let the alternative investments be sized in context, so the advisor sees the whole household and not just the alternatives sleeve in isolation.